To look up deals, companies and documents held in Meridian while working in Claude, a user can turn to a plugin built for that job. Those three kinds of record headline what it can query, and its description adds "and more" after them. The plugin appears in the Claude marketplace under the name Meridian AI.